Claude Opus 4.5, Claude Sonnet 4.5, and Claude Haiku 4.5 can't be used for threshold compaction on a message thread in the Claude API. Threshold compaction is the beta feature that summarizes older context automatically at a token trigger, requested through the `compact_20260112` edit. A thread request that sends this edit to one of those three models returns a 400 error. The thread needs a model that supports the feature, such as `claude-opus-5-6`.